Updating a campaign or a page, scheduling content, and locating assets for an experience being authored are all jobs that an author can ask for in plain language. The Claude marketplace listing that makes this claim is the one for the Adobe Experience Manager plugin, which is added to Claude to manage content in Adobe Experience Manager (AEM).